Coordinating several agents inside one Claude Managed Agents session is still a beta capability, whichever model the agent runs on. Because it isn't yet part of the standard API, a request has to opt in with a beta header. The feature is called multiagent orchestration, and the header value that its requests must carry is `managed-agents-2026-04-01`.